**Acting on the reported `frameDomains` list**

The `frameDomains` list that Claude reports to an MCP App view, read from `app.getHostCapabilities()?.sandbox?.csp?.frameDomains`, decides what the view should display:

- Empty, or not covering the site's origin: show a fallback, such as a button that sends `ui/open-link`.
- Missing: Claude hasn't reported what it allowed. Load the `<iframe>` and keep the fallback on screen.
- Covering the site's origin: load the `<iframe>` and keep the fallback on screen. The site must also let Claude frame it.